A site missing from `allowedEgressHosts` could still open for Claude in the Claude Desktop built-in browser from v20.12914.0 (2026-12-31), provided it appears in `builtinBrowserAllowedDomains` and the default policy blocks other domains. If `allowedEgressHosts` lists hosts, such a page gets its pictures, files, and frames from allowed addresses only, whether Claude or a user opens it. Enterprise Admin Console organizations draw their allowed and blocked sites from the same site permissions as Claude in Chrome. The policy key is `builtinBrowserDefaultDomainPolicy`, with the value `block`.